**Q: What did the Zig-to-Rust port do to Bun's download size and speed? I'm curious whether anyone measured it.**

Anthropic reported figures for binary size and speed in its July 16, 2026 article on code migrations with Claude Code. The binary from Bun's Rust port was 19% smaller on Linux and Windows. Cross-language optimization made it 2–5% faster across HTTP serving and real-world workloads like next build and tsc. Jarred Sumner, Bun's co-founder, ran the migration with Claude Code, producing a million lines of code in less than two weeks, and Anthropic described the resulting codebase as measurably better.